**I inherited a Claude eval with a file of expected answers. Does it matter who wrote them, as long as they look fine?**

It matters enough to record. Ask where the ground truth (the expected answers) came from and store the answer as a tag with one of three values: human-written, human-verified, or a model's outputs. In the third case, also note which model produced them. The origin changes what a score means. Reference-match scoring grades an output by how closely it matches the stored answer, so when the stored answers are a model's outputs, it rewards imitating that model instead of being right. Answers that look fine on a skim can still have this effect.